# How to set up the Google Drive connector in Claude

The Google Drive connector links Claude to your Drive files. It is offered on all six Claude plans: Free, Pro, Max, Ultra, Team, and Enterprise.

**Before you begin**

- On a Team or Enterprise plan, an Owner has to add Google Drive for the organization first. Until that happens, it is missing from your connector list. After the Owner adds it, every member still connects their own Google account.
- Decide which Google account to use. Google builds and operates the connector, and Claude's reach is limited to the files that the signed-in account can open.
- Look at your approval settings. Under some of them, such as the **Auto** permission mode, Claude can create files without asking you, and it can also share, move, or trash files that it created. If you want to approve each change, check those settings before you start.

**Steps**

1. In claude.ai, open the Connectors directory at claude.ai/customize/connectors.
2. Select **Google Drive** to open its page.
3. Select **Connect**, **Connect to Claude**, or **Add**. Use whichever label the page shows.
4. Sign in to Google and grant the permissions it requests.

**Confirm that it worked**

Back in Claude, open the list of your connectors at claude.ai/customize/connectors/yours. Google Drive should be there without a **Connect** button.

**After setup**

Connecting is a one-time task done from your connector settings. From then on, Claude can use Drive in any conversation where you turn the connector on. You can also pick Drive files yourself and add them to a chat or to a project's knowledge.